A portfolio manager reviewing a draft complained that the price target arrived with a single table and nothing showing how it was reached. The Valuation section (pages 31-34) of the initiating-coverage report template, in Anthropic's `anthropics/financial-services` repository, calls for a fuller set of exhibits. Two cover the DCF, or discounted cash flow model: a sensitivity analysis drawn as a heat map, and a waterfall that runs from the present value of cash flows to equity value. Two cover peers: a trading comps scatter plot of growth vs. multiple, and peer valuation multiples as a grouped bar chart. A valuation football field, a range chart that shows all valuation methods as horizontal bars, comes next. Price target scenarios close the list as bars showing upside and downside. The author added these before resubmitting.